`perf_fields` is the entry in `_state.json` where the `/claude-api build-eval` workflow, which builds an eval for a Claude-powered app, keeps the side-channel metrics that the developer picked. Side-channel metrics are per-case measurements other than output quality, such as latency or output length. Each picked metric shows up in two places: as a column in the report's full viewer, and as a column in the status table of hillclimb, the process of improving the app over rounds against the eval. Metrics left unpicked appear in neither.